App Attest can't be performed in the Simulator, nor on hardware that lacks a Secure Enclave. This authentication method, which lets genuine iOS and macOS app installations call the Claude API directly, requires a physical device. For the stretch of development that happens in the Simulator, authenticate to the Claude API with an API key instead.